A high school English teacher pastes a link to the teacher edition for an entire unit and asks Claude to tier one day's lesson from it. She wonders why Claude would ask her to confirm details when everything is in the link.

The reason is spelled out in the k12-lesson-differentiation skill, part of Anthropic's anthropics/k12-teacher-skills repository on GitHub. A fetched link lands in the conversation whole, so a document bigger than one lesson, such as a module or unit teacher edition, will not fit. When a link points at such a document, the skill tells Claude to work from what the request itself says about the lesson and to confirm the specifics with the teacher. Topic, grade and standard carry enough to build from. This is the same way Claude proceeds in Scenario C, where no lesson was supplied and it has asked its clarifying question.